**Reviewing an agent that reads content you don't trust**

Before an agent handles untrusted input, take stock of the tools and credentials it holds. Three tool abilities matter most: writing files, running commands, and changing records. For Claude Managed Agents, a beta feature, the security recommendation separates such input from powerful tools with one rule. Any tool with one of those three abilities, on an agent exposed to untrusted input, must not have its permission set to `always_allow`.